Freelance designer Colette was asked to produce the listing images for a client's garden-planning tool and had started building her own layout from a blank canvas. The tool is an MCP App, meaning a remote MCP server that surfaces interactive UI, and it is headed for the Claude Connectors Directory, where such listings show a carousel of screenshots.

A carousel template already exists in the Anthropic MCP Apps Figma community file:

https://www.figma.com/community/file/1597641111449594397/mcp-apps-for-claude

She can work from that template and then check her exports against the directory's specifications: 3–5 PNG images, at least 1000px wide, cropped to the app response without the prompt. The prompt text for each screenshot is supplied separately, and video or GIF files aren't accepted.